Three people's work changed when a revenue team began making its own tools instead of getting them from engineers, as Anthropic's case study tells it. Patrick Donnelly, a Revenue Operations manager, automated renewal prep and turned to pipeline automation and customer health scoring. Blake Umlauf left a business development rep role to become GTM Engineer. Franz-Josef Schrepf, who called himself "a revenue leader, not an engineer," said a few weeks were enough to start building workflows used daily. The three work at OpusClip, and their tool was Claude Code.